**We set up Workload Identity Federation months ago by clicking through the Claude Console. Now that we're moving to infrastructure as code, should we rebuild everything through the API?**

Keep what you have and import it. Issuers, service accounts and rules that you made with the Console's **Connect workload** wizard can be listed through the Workload Identity Federation endpoints of the Admin API. Once listed, bring them into your infrastructure-as-code state instead of creating them again.

With an `org:admin` OAuth token available, the Python SDK can print the existing IDs:

```python
client = anthropic.Anthropic()

for sa in client.organization.service_accounts.list(limit=20):
    print(f"{sa.id}: {sa.name}")

for issuer in client.organization.federation.issuers.list(limit=20):
    print(f"{issuer.id}: {issuer.name}")
```

Rules are listed with `client.organization.federation.rules.list`, which can filter by `issuer_id`. Service account IDs begin with `svac_`, issuer IDs with `fdis_` and rule IDs with `fdrl_`.